**Why a non-git folder's local allow rules wait for trust in Claude Code**

Determining whether a folder lies outside any repository requires running git. On v2.1.207 and later, Claude Code performs that check only after you have trusted the folder. As a result, `.claude/settings.local.json` allow rules in an untrusted folder outside a git repository stay unapplied, even on an updated install. The exception covers your home directory and any other configuration home, which don't have to wait. In other such folders, the step that unblocks the rules is accepting the trust dialog.